If PowerShell refuses to load `npm.ps1` or `claude.ps1` while you install or start an npm copy of Claude Code on Windows, and reports that `running scripts is disabled on this system`, one solution is to let your user run locally created scripts. That means setting the execution policy to `RemoteSigned` with the scope `CurrentUser`, and then trying the failed step again. The command that makes this change is:

```powershell
Set-ExecutionPolicy -ExecutionPolicy RemoteSigned -Scope CurrentUser
```